Showing video in an app built on Zoom Video SDK 1.8 or later takes two steps. Video is started with `await stream.startVideo()`, and it is then rendered to a canvas for a given user:

```javascript
await stream.renderVideo(
  document.querySelector('#video-canvas'),
  myUserId,
  1280, 720, 0, 0, 3
);
```

The five numbers are example values for width (1280), height (720), x (0), y (0) and quality (3). This two-step pattern is described in the SDK Upgrade Guide, a reference file of the partner-built Zoom plugin for Claude in the knowledge-work-plugins repository.